A litigation practice profile that shows `[PLACEHOLDER]` markers and a dated footer reflects how it was produced: captured answers were filled in, and topics the user skipped were marked. Its layout comes from a template, `${CLAUDE_PLUGIN_ROOT}/CLAUDE.md`, which supplies the section scaffold. The completed document is saved in the plugin config:

```
~/.claude/plugins/config/claude-for-legal/litigation-legal/CLAUDE.md
```

These writing rules are what Claude is told to follow by `cold-start-interview`, the setup skill of the litigation-legal plugin in anthropics/claude-for-legal on GitHub.